Yusuf looks after two deployments of his company's Claude Code sign-in server, both tied to the same login provider. Staging lets everyone in, while production rejects the same people with `id_token missing email claim`. He suspects a version mismatch.

A configuration difference explains it. Claude apps gateway raises this rejection only when `allowed_email_domains` is set. Production restricts email domains, so an id_token (the identity token from the identity provider) with no `email` claim fails, and the log shows `token exchange failed request_id=<id>: id_token missing email claim`. Staging has no `allowed_email_domains`, and in that case a missing email mints a session with no email.

A successful staging sign-in therefore doesn't prove that the provider sends `email`. The underlying cause is that the provider isn't including `email` in the id_token by default, and Yusuf configures it to emit the claim.